**Why is `resource_descriptor` missing from my sync source delete events?**

*I wrote one parser for all three Claude project sync source activities in the Compliance API, figuring they share a schema.*

They overlap but aren't identical. `claude_project_sync_source_deleted`, logged when a source is disconnected from a project's knowledge base, has no `resource_descriptor` field and no `config_changed` field.

`resource_descriptor` appears on two activities: `claude_project_sync_source_created` and `claude_project_sync_source_updated`. It is an optional string there and can be null. `config_changed` belongs to the updated activity alone, as an optional boolean that can also be null.

The fields your parser can expect on all three include `claude_project_id`, `claude_project_sync_source_id` and `provider`. Handle the other two per activity type, and allow for their absence.